Short-lived tokens handed to the Claude for Office add-in by a bootstrap endpoint, the self-hosted handler for per-user config, are the case that calls for an expiry time in the response. The add-in then fetches the config again before that time. A response in which nothing expires gains nothing from the extra fetch, so the claude-for-msft-365-install plugin advises against using the expiry as a keepalive. The expiry field in question is `bootstrap_expires_at`.